**Q: My Python agent runs fine from the terminal, but launching it from my IDE gives `CLINotFoundError`. Claude Code is definitely installed, so how can it be "not found"?**

The likely cause is a different `PATH`. If you haven't set `cli_path`, the Python Claude Agent SDK relies on searching for the `claude` executable, and processes started outside your shell, for instance by an IDE or a service manager, often get a `PATH` that differs from the one in your terminal.

Test it where it matters by running this in the same environment your application runs in:

```
claude --version
```

A success in your regular shell doesn't settle the question. The command has to work in the environment that the IDE or service manager gives your application.